Confirmation has arrived for a bicycle manufacturer that uses Claude through a cloud provider: its Anthropic account team says it is eligible to use Claude Opus 5.6 there with zero data retention. The developer of its parts-lookup assistant for factory staff now wonders whether more paperwork stands between her and launch.

For this tool, none does. Once the Anthropic account team confirms eligibility, an organization on a cloud provider signs no additional terms with Anthropic for its own internal use of Claude Opus 5.6 or for non-promptable offerings.

Promptable offerings are treated differently. Before using Claude Opus 5.6 with zero data retention for one, the organization must accept the Platform Zero Data Retention terms, unless terms it has already signed cover the model. Without a confirmation of eligibility, it would use Claude Opus 5.6 with 30-day retention.